**Q: Opus 5.5 with fast mode is over budget for our phone bot. If we go cheaper, do callers have to sit through a longer silence before it starts talking?**

Not in the eval from the Claude Cookbook on latency optimization (November 2, 2026). Its cost-constrained phone line option was Sonnet 5.5 at medium effort with bigger pages, meaning tools return more of a long result per call. It matched the 0.65-second p90 time to first token of Opus 5.5 at low effort with fast mode, at about a quarter of the price and 95.9% accuracy. The tradeoff came at the other end: its p90 time to last token, the wait for the entire final response, was 5.1 seconds longer. The workload was synthetic.